**The `regex` grader in Claude Code plugin evals**

`regex` is a grader type (a pass/fail check) for suites run with `claude plugin eval` in Claude Code v2.1.269 or later. Its options are `pattern`, `flags`, `match` and `target`. It passes when `pattern`, a JavaScript regular expression, is found in the target, which by default is Claude's final response. Setting `match: not_contains` requires the pattern to be absent, and `match: "count:N"` requires exactly N matches. Inline `(?i)` isn't supported, so case-insensitive matching has to be requested with `flags: i`.

```markdown
---
type: regex
pattern: "summary"
flags: i
target: last_message
---
```